Claude's PubMed connector retrieves the full text of an article only when that article is in PubMed Central (PMC), a free full-text archive of biomedical literature. PMC is much smaller than PubMed: it has approximately 8 million full-text articles, while PubMed has over 36 million citations with abstracts. For a paper with no full text available, Claude can provide metadata such as the title, authors and abstract, if available, along with a link to the full article.